No cleanup step sits between Claude's reply and the JSON parser in Anthropic's Python example of batch content moderation on the Claude API. The text of the reply, held in `text_block.text`, is parsed as it arrives:

```python
assessment = json.loads(text_block.text)
```

The prompt asks for output suited to that direct parse. It rules out decoration with "Do not include markdown formatting or code fences in your response," and it introduces the required format with the words "Respond with ONLY a JSON object."